Identifiers of Claude Tag Bundles, which group the access Claude can use in a Slack channel or workspace, begin with the prefix `capp_`. In the Anthropic Terraform provider, such an identifier appears twice on the `anthropic_beta_claude_tag_bundle` data source. It comes back in the read-only `id` attribute, and it goes in through the one argument the data source requires, the String `bundle_id`:

```hcl
bundle_id = "capp_..."
```